Two things actually differentiate Rakuten, in the view of its General Manager of AI for Business, Yusuke Kaji: the agentic experience, and integrating agents with corporate systems in a safe, governed way. He said engineers who had worked on making agents reliable and scalable could be moved to those two areas, since running the agent execution layer had stopped being a core objective. What freed them, by his account, was Anthropic's Claude Managed Agents handling scalability and reliability.